Squeezing the tokens that Claude is told it may spend has a favorable first stretch and a worsening tail. On coding tasks measured by Anthropic, the proportional saving per task far exceeded the handful of pass-rate points given up. Each further squeeze costs more in pass rate, though, and an extremely small allowance can lead to output resembling a refusal. The Claude API control behind this tradeoff is the task budget, which is in beta, requires streaming and is unavailable on some current models.